**Where do I see a history of what Inference hooks has done, and can I match a denial to our own server's logs?**

Look in your organization's Activity Feed. Inference hooks, the Claude Enterprise feature that asks your AI security server for allow or deny verdicts, records four kinds of activity there: configuration changes, denials, circuit breaker trips, and requests that went ahead without inspection because no verdict could be obtained. The last kind appears only while **Enforce verdicts** is on and **Mode** is **Allow the request**.

Matching denials is supported. Each denial record includes identifiers that let you join it to the corresponding record in your own system.